Eight tools cover flight status, flight search, city guides, promotions and bookings in one airline app for Claude. Going by their names, `flight-status` and `flight-status-by-route` concern status, while `search_flights` and `search_inbound_flights` concern search. City guides and promotions correspond to `get_city_guide` and `get_airline_promotions`, and bookings to `get_booking_details` and `get_booking_baggage_allowance`. This is the tool set shown in the Claude marketplace for the official Turkish Airlines MCP App.